`tsp_account` is the resource name in most of the granular OAuth scopes for a Zoom user's TSP accounts, as listed in the Zoom plugin's granular scopes reference in anthropics/knowledge-work-plugins. Adding an account uses `tsp:write:tsp_account`, getting one uses `tsp:read:tsp_account`, updating uses `tsp:update:tsp_account` and deleting uses `tsp:delete:tsp_account`. Listing a user's TSP accounts has a different resource name, in `tsp:read:list_tsp_accounts`. All five scopes also have `:admin` and `:master` variants.